`shareAction`, an `IZoomVideoSDKShareAction` object, is the starting point for subscribing to a share in the Zoom Video SDK for Windows. The Zoom plugin's guide warns that it must come from the callback, which is `onUserShareStatusChanged`. Its `getShareCanvas()` method leads to a view subscription that the SDK renders, and its `getSharePipe()` method leads to raw share data delivered to a delegate.

```cpp
// shareAction comes from the callback
shareAction->getShareCanvas()->subscribeWithView(hwnd, aspect)
shareAction->getSharePipe()->subscribe(res, delegate)
```